File creation in the Claude app, where Claude makes and edits files directly, saves time on five kinds of work:

1. Combining data from different PDFs, websites and spreadsheets.
2. Transforming content between formats, such as a text document into slides or a PDF into a spreadsheet.
3. Handling repetitive calculations or formulas.
4. Creating multiple related documents, like a report, presentation and spreadsheet, with consistent data.
5. Standardizing inconsistent information by cleaning formats, merging duplicate entries or normalizing naming conventions.